`/v1/organizations/service_accounts` is the Claude Admin API path for an Anthropic organization's service accounts. Requests to it need an `org:admin` OAuth bearer token, and an API key is not accepted. The Python SDK accessor is `client.beta.organization.service_accounts`, with `create`, `list` and `archive`.

```python
accounts = client.beta.organization.service_accounts.list()
```

In the `ant` CLI, the equivalent is `ant beta:organization:service-accounts create|list|archive`.